**How to stop keeping managed settings beside the Enterprise Admin Console**

An admin who no longer wants a computer's managed settings to run beside the Enterprise Admin Console for Claude Code in the terminal starts with the organization's ID. That ID sits in the managed settings, in either `forceLoginOrgUUID` or `allowedAdminConsoleOrgUUIDs`. If other IDs share the setting, only this organization's ID is taken out. If it stands alone, the admin deletes the setting itself. One more managed setting goes at the same time, provided the admin had set it: `enforceAnthropicSignIn`.